Hunting through application code for a kill switch, a developer at a furniture retailer wants one place to stop every internal app from having Claude call remote tool servers. Editing each service separately would take days.

The control is in the Claude Console. Direct calls from the Messages API to remote Model Context Protocol (MCP) servers go through the MCP connector, a beta feature, and an organization admin can switch it off. The admin opens the **Capabilities** page at platform.claude.com/settings/capabilities and turns off **Allow access to the MCP connector**.

Three conditions matter for planning. The setting is on by default, so access stays open until someone changes it. A change can take up to an hour to apply, so a test run right afterward may not reflect it. The setting is also available only on the Claude API, Claude Platform on AWS, and Claude Models on Google Cloud (Anthropic managed).